**What a `clls_` string identifies**

A string beginning with `clls_` in a Claude Compliance API response identifies a local session, such as one that ran in Cowork or Claude Code. No two local sessions in the same parent organization share one. Code shouldn't decode the string or depend on its internal structure, since the format can change with no notice given; it is meant to be handled as opaque. The string is found in the session object's `id` field.